Who sets the amount of thinking, the developer or the model? On earlier Claude models the developer does it manually through `budget_tokens`, a mode named extended thinking. On Claude Opus 4.7 the model makes that decision and the effort parameter steers it, which is adaptive thinking. Claude Haiku 5.5 is listed as "Adaptive" in the same way as Claude Opus 4.7, whereas the listing for Claude Opus 5.6, Claude Sonnet 5.6, and Claude Fable 5.2 reads "Adaptive (always on)".